Accepting a family of JWT subjects in a Claude Platform Workload Identity Federation rule takes an asterisk at the end of the value: the token's `sub` claim then only needs to begin with whatever precedes the `*`. Leave the asterisk off and `sub` has to equal the whole string. Letter case matters in both forms. The matcher that behaves this way is `subject_prefix`, set in the rule's `match` block.